**Signed tokens for Claude Design previews**

Signed tokens control who can open a Claude Design project preview. They are short-lived passes that prove a person is allowed in. Claude re-checks these tokens against the sharing permissions every time someone opens the preview, not just the first time. Because of that repeated check, removing someone's access locks that person out right away.